`strictPluginOnlyCustomization`, a Claude Code managed setting, has a side effect beyond the surfaces it names. As soon as any one of `"skills"`, `"agents"`, `"hooks"`, or `"mcp"` is locked, Claude Code also stops loading skills-directory plugins. Those are the plugin folders that users keep under `~/.claude/skills/` or `.claude/skills/`. Even this configuration, which names only MCP servers, stops them from loading:

```json
{
  "strictPluginOnlyCustomization": ["mcp"]
}
```